**Q: Two places in our code force a tool. One sends an email, the other just pulls fields out of résumés. Same fix for both on Claude Sonnet 5.6?**

Different fixes, because the reasons for forcing differ. Claude Sonnet 5.6 returns a 400 for `tool_choice` types `any` and `tool`, so both Claude API requests must change.

The email tool does real work and has to be called. Use `tool_choice` `{"type": "auto"}`, tell Claude in the prompt to use `send_email`, then confirm a call was made and retry if it wasn't, because `auto` leaves the decision to the model.

The résumé tool was only a way to get JSON back. Replace it with structured outputs, configured through `output_config.format`. The same split applies on Claude Sonnet 5.5, Claude Opus 5.5 and 5.6, Claude Fable 5.1 and 5.2, and Claude Mythos 5.1 and 5.2.